The end-to-end evaluation in the Claude Cookbook guide "Retrieval augmented generation" (published July 2, 2024) scores a retrieval augmented generation (RAG) system over 100 questions. For every question, a Claude judge compares the system's Generated Answer with a reference called the Correct Answer. The judge replies with its reasoning and a verdict of true or false, wrapped in `<content>` tags:

```xml
<content>
<explanation>The Generated Answer is correct. ...</explanation>
<is_correct>true</is_correct>
</content>
```

Claude 3.5 Sonnet served as the judge in the recorded run, and Claude 3 Haiku generated the answers. Re-running on current models will give different absolute values.